"Are we missing out on a better model?" asks the founder of a two-person startup that makes an itinerary optimizer for touring bands. He has seen two names with the same version number, and his company has never gone through any verification with Anthropic.

In terms of capability, he is missing nothing. Claude Mythos 5.2 (`claude-mythos-5-2`) has the same capabilities as Claude Fable 5.2 (`claude-fable-5-2`). What separates them is access. Claude Fable 5.2 is available to all customers on the Claude API. Claude Mythos 5.2 is available to organizations verified through Anthropic's verification programs, and the Cyber Verification Program is one example.

Since the startup isn't a verified organization, the founder uses `claude-fable-5-2` as the model ID in his Claude API requests. That all-customers statement covers the Claude API, so availability on other platforms has to be checked separately.